**Q: I assume that if Claude Security's early reachability audit turns up something serious, contacting the maintainers is left to me?**

That is correct. The early reachability audit, stage 2 of the attack-surface-analysis skill in the Claude Security plugin for Claude Code, tells Claude to stop before publishing or reporting anything. Vulnerability reports, public patches, and maintainer contact belong to the user, and the audit's inventory and findings are left for the user to act on. If Claude finds a likely vulnerability mid-audit, the skill tells it to flag the issue to the user immediately, treat the details as sensitive, and leave all reporting to the user, coordinated disclosure included.